**Webinar note: Building on the Claude Platform**

Anthropic hosts a webinar named "Building on the Claude Platform" at anthropic.com/webinars/building-on-the-claude-platform-claude-fable-5-and-model-orchestration-patterns. Its subject is a pair of multimodel patterns, meaning designs that bring a second Claude model into a workload: the advisor and the orchestrator. The format is a walkthrough to watch. Multimodel architectures belong to the tradeoff group of cost levers, which exchange cost for intelligence, and Anthropic describes them as narrower than a lever such as prompt caching.